**Q: Can I delete `AUTH` from the Python upload sample to simplify it? I assume calls without a token get blocked anyway.**

Leave it in. In Anthropic's Python sample for receiving files from Claude through the experimental MCP extension `io.modelcontextprotocol/files` (run with `mcp` 2.3.0), both `AUTH` and `TOKEN_VERIFIER` must stay. Without them, a call that carries no token reaches your tool.

You define `AUTH` above the sample as an `AuthSettings` from the SDK, with two values: `issuer_url` is your authorization server's URL, and `resource_server_url` is your connector's address. `TOKEN_VERIFIER`, which you also define, is the object whose async `verify_token` method decides whether a token is valid.